**Q: The Debugger in the Pixeltable plugin is only for pipelines that fail outright, isn't it? Mine seems stale rather than broken.**

That's too narrow. The Debugger agent diagnoses Pixeltable pipelines that are failing or stale, so a stale pipeline falls within its job. It is one of the two specialist agents in the Pixeltable plugin from the Claude marketplace, alongside the Pipeline Architect, which designs schemas. The Debugger works by two methods: CLI (command-line interface) inspection and SDK (software development kit) validation. One of the example requests in the plugin's listing concerns debugging: "debug why my computed column returns empty results". The listing also says the Debugger encodes Pixeltable-specific best practices and anti-patterns.